A developer at a shipping company hit awkward cases while testing a rewrite on new inputs. For one input the new program wrote no file at all, the old program rejected another, and a colleague had already signed off one difference in an earlier round.

The fresh-input check in `/code-modernization:modernize-verify`, part of the Code Modernization plugin, covers all three. If a side legitimately writes no file, Claude saves an empty one so a person can approve the difference. If the legacy refuses an input, Claude finds out why by running its loader by hand, leaves the input out, and lists it in `leftOut` with the reason:

```json
"leftOut": [ "F17: the legacy loader refused it (duplicate keys)" ]
```

On a re-run, Claude keeps `fresh-cases.json` and any `approvedDifference` a person added, and adds new inputs.